The Android Lifecycle Workflow is a page in the Video SDK skill of the Zoom plugin for Claude, which lives in the partner-built folder of Anthropic's knowledge-work-plugins GitHub repository. Its flowchart lays out eight stages for an Android app that uses the Zoom Video SDK, in this order: fetch a token from the backend, initialize the Video SDK, join the session, bind event listeners, start local media, handle remote user/media events, leave the session, and clean up listeners and media.